To save typing, a developer at a translation agency imports the event-name constants from a live chat view into a new notification handler. Signature checks pass and deliveries arrive, yet the branch that should alert a project manager never runs.

The constants came from the Claude Managed Agents SSE (server-sent events) stream, and webhook `data.type` values are a separate namespace. The names are close enough to mislead:

| SSE event type | Webhook `data.type` |
|---|---|
| `session.status_idle` | `session.status_idled` |
| `span.outcome_evaluation_end` | `session.outcome_evaluation_ended` |

SSE constants must not be reused in webhook handlers. With the Python SDK, the handler matches on the webhook spelling:

```python
event = client.beta.webhooks.unwrap(
    request.get_data(as_text=True),
    headers=dict(request.headers),
)
data = event.data
match data.type:
    case "session.status_idled":
        session = client.beta.sessions.retrieve(data.session_id)
        notify_user(session)
```

Keeping two separately named sets of constants prevents the mix-up from returning.